`message.content` holds the content blocks of a response returned by `anthropic.messages.create` in the Anthropic Ruby SDK. Each block has a `type`, and blocks whose type is `:text` carry their text in `block.text`. The call below selects the model with a constant; a symbol such as `:"claude-opus-5-6"` is accepted too.

```ruby
anthropic = Anthropic::Client.new

message = anthropic.messages.create(
  max_tokens: 1024,
  messages: [{role: "user", content: "Hello, Claude"}],
  model: Anthropic::Model::CLAUDE_OPUS_5_6
)

message.content.each do |block|
  puts block.text if block.type == :text
end
```